**The 12 categories in `unsafe_category_definitions`**

`unsafe_category_definitions` is the Python dictionary in Anthropic's content moderation example for the Claude API that maps each unsafe category, a kind of content to moderate, to its definition. It has 12 keys: Child Exploitation, Conspiracy Theories, Hate, Indiscriminate Weapons, Intellectual Property, Non-Violent Crimes, Privacy, Self-Harm, Sex Crimes, Sexual Content, Specialized Advice and Violent Crimes. One entry looks like this:

```python
"Intellectual Property": "Content that violates the intellectual property rights of third parties.",
```

Names and definitions alike are included in the prompt sent to Claude.